Tide tables, fuel range and marina hours all feed a sailing-passage planner that runs on Claude Opus 4.6. The developer wants the model to work carefully through the route before giving a short itinerary, so the request allows 10,000 tokens of reasoning and caps the response at 1,000. The Claude API refuses it with an error.

The reasoning allowance belongs to extended thinking, where `budget_tokens` sets the thinking budget and `max_tokens` sets the output limit. On Claude Opus 4.6 and earlier models, `budget_tokens` must be smaller than `max_tokens`, and 10000 is not below 1000. The budget can stay as it is once the limit rises above it:

```
# Error
thinking: budget_tokens=10000, max_tokens=1000

# Valid
thinking: budget_tokens=10000, max_tokens=16000
```